A film post-production house is starting a brand-new internal tool that turns editors' notes into shot lists. Nothing is deployed yet, and the developer wants the workspace configured in one pass, with no second visit to change its data settings.

That works with Enterprise Frontier Safeguards (EFS), which is in beta on Claude Platform. On the Workspaces page of the Claude Console (https://platform.claude.com/settings/workspaces), create the workspace and select **Enterprise Frontier Safeguards**, your storage, and your key if you use one.

Prepare the bucket beforehand. The Claude Console can't create an EFS workspace unless a bucket is selected under **Sealed Safety Data storage**, the setting that determines where Anthropic sends encrypted prompts, responses, and model reasoning. The bucket becomes usable once **Test setup** passes. Even in a new workspace, send only test requests with no sensitive data until 10 minutes after the first new object arrives under `slab/` or `safeguards-data/slab/`.